**Implementing the registry's OpenAPI spec**

A developer building a third-party registry service for Model Context Protocol (MCP) servers finds the contract to implement at https://github.com/modelcontextprotocol/registry/blob/main/docs/reference/api/openapi.yaml. This OpenAPI spec is defined by the MCP Registry, which is in preview and may see breaking changes before general availability. Once an API implements that spec, it is what the MCP project calls an "MCP Registry API".